Reviewing a student's analysis, a principal investigator wants to know what happens to the new cells between loading and results: which genes are kept and how training is configured.

The student used `map_query_to_reference` from the scArches guide in the scvi-tools skill of Anthropic's bio-research plugin. The function works on a copy of the query data, subsets it to the reference model's genes, and stores the counts in a layer. It then maps and fine-tunes with `ModelClass`, which is `scvi.model.SCANVI` or `scvi.model.SCVI` depending on `model_type`:

```python
adata_query = adata_query.copy()
adata_query = adata_query[:, reference_model.adata.var_names].copy()
adata_query.layers["counts"] = adata_query.X.copy()

ModelClass.prepare_query_anndata(adata_query, reference_model)
query_model = ModelClass.load_query_data(adata_query, reference_model)

query_model.train(
    max_epochs=max_epochs,
    plan_kwargs={"weight_decay": 0.0}
)
```

The guide explains the zero weight decay as less regularization for fine-tuning.